A credit analyst is offered a corporate bond whose yield looks generous. She can't yet tell whether the extra yield is a bargain or fair pay for the issuer's risk, and she wants to know how the position would behave if rates moved.

Bond Relative Value, one of the Fixed Income & Rates workflows in the LSEG plugin for Claude, addresses both questions. As the marketplace listing describes it, the workflow first prices the bond. It then decomposes the bond's spread into three parts: G-spread, credit spread and residual. Finally it stress tests the bond across rate scenarios. The purpose of the three steps is to determine whether the bond is rich or cheap, meaning expensive or inexpensive in relative terms. The plugin is designed for users with active LSEG data entitlements.